Streaming, loading states and background compaction make the wait feel shorter in a Claude API application. Streaming replies reduces the perceived wait while the model is working. During that time the interface can also show a thinking summary, progress updates or the tool that is currently running. Compacting in the background keeps long conversations from stalling on a summary, because no turn has to wait for it.